**Q: The first testing level for slash commands is only about the file itself, not about running the command, right?**

Right. In the testing guide that ships with the command-development skill (in the plugin-dev plugin of Anthropic's claude-plugins-official repository), Level 1 is called syntax and structure validation. It covers three things for a Claude Code slash command: the syntax of its YAML frontmatter, which is the settings block between `---` lines at the top of the file; its Markdown format; and its file location and naming. In the guide's examples, that means a file with a `.md` extension in `.claude/commands/`, such as `.claude/commands/my-command.md`. Actually invoking the command comes later, at Level 3, manual command invocation.